Replacement is the only way to alter `mcp_server_url`, `scope` or `aud_tenant` once the vault credential exists, because these fields are immutable. It pays to copy the MCP server's `https` URL as the agent declares it, and to read the server's documentation for which of the optional pair, `scope` and `aud_tenant`, it expects. All three sit in the `auth` object beside `type: "wag"`, the credential type for workload authorization grants in Claude Managed Agents (Claude API beta, by request).